**I'm new to Zoom integrations and trying to sketch a backend that both changes things in our account and reacts to events. What does the overall flow look like?**

The partner-built Zoom plugin for Claude, in Anthropic's knowledge-work-plugins repository, lays this out in four steps in its "Server-to-Server OAuth With Webhooks" guide:

1. Your backend periodically requests a Server-to-Server (S2S) OAuth access token.
2. Your backend calls Zoom REST API endpoints to create or update resources.
3. Zoom calls your webhook endpoint, the URL where you receive events, for meeting, webinar, recording and other events.
4. Your webhook handler verifies that the request is authentic and enqueues asynchronous work.

In the first two steps your backend initiates the requests. From the third step the direction reverses, because Zoom is the caller and your server receives.